**`aud` for the client assertion: is it `https://api.anthropic.com`?**

That URL belongs to the other JWT. A back end for Linked billing (Claude Platform OAuth, beta) sends an identity-provider JWT to two places, and each checks the audience separately.

Federation, which authenticates your operator service account to the Claude API, requires your federation rule's audience. If the rule leaves its audience blank, it expects `https://api.anthropic.com`.

The client assertion, sent to `auth.claude.com` in the code exchange, must have exactly one audience. Use the **Expected audience** value from your OAuth app's **Client authentication** tab. A token listing several audiences doesn't meet that requirement.